**Q: Which Arcjet plugin skills are deprecated?**

Three skills in the Arcjet plugin for Claude are marked deprecated:

- `add-ai-protection`
- `add-guard-protection`
- `add-request-protection`

All three still appear among the plugin's contents in its Claude marketplace listing, but each description opens with the same notice: "Deprecated: use the `arcjet` skill instead." The replacement is therefore identical in every case. The `arcjet` skill adds Arcjet security protection to HTTP routes, AI agent tool calls, MCP servers, background jobs and queue workers, and it covers rate limiting, bot detection, email validation and prompt injection.